Running a setup script twice is routine for the developer of a board-game rules assistant, but the second run stops with HTTP 409 from the Claude API. His first idea is to wrap the call in a loop that resends it until it passes.

A 409 has the type `conflict_error`, meaning the request conflicts with the current state of a resource. Two typical causes are that the resource was modified concurrently, or that a value that must be unique is already in use. A script that ran once already is a likely candidate for the second cause.

The order of steps matters: resolve the conflict, then retry the request. For a duplicate, that means choosing a different value or skipping the step that already succeeded. For a concurrent change, it means looking at the resource's current state and rebuilding the request against it before sending again.